**`cache_control` is what enables caching, not the system message**

`cache_control` turns on prompt caching in the Claude Messages API. It can appear in two forms: the top-level automatic caching field, or an explicit breakpoint on a content block such as `"cache_control": { "type": "ephemeral" }`. A request with neither form is not cached. Appending a mid-conversation system message (a `role: "system"` entry inside `messages`) creates no cache entry by itself. Such a message avoids disturbing a cached prefix, but when caching was never enabled there are no savings for it to preserve.